`ant apply` (`ant` CLI 1.30.0 or later) accepts a Claude API agent written as a Markdown file under `agents/`. The frontmatter holds the agent's configuration, and the body is its system prompt. The command infers the kind from the path, here the `agents/` directory. This is `agents/summarizer.md`:

```markdown
---
name: Summarizer
model: claude-opus-5-6
---

You are a helpful assistant that writes concise summaries.
```

Apply it with:

```bash
ant apply agents/summarizer.md
```